`/singlestore-query` is a slash command in the SingleStore plugin for Claude Code that turns natural language into SQL run via MCP. The SQL is read-only. SingleStore made the plugin, and its description in the Claude plugin marketplace names read-only Starter queries among its features. The command is one of four that the plugin includes.

```
/singlestore-query
```